One member quits a book club, and the club's scheduling bot needs her line gone from its saved roster. The developer wonders whether the whole roster must be written out again to drop one entry.

It doesn't. The Claude API memory tool, which lets supported models such as `claude-opus-5-6` keep files across conversations, has a `str_replace` command that takes `path`, `old_str` and `new_str`. With all three fields it swaps text, for example `"old_str": "Host: Dana"` and `"new_str": "Host: Priya"`. The `new_str` field is optional, and leaving it out deletes `old_str` with nothing put in its place:

```json
{
  "command": "str_replace",
  "path": "/memories/roster.txt",
  "old_str": "- Dana (prefers mysteries)\n"
}
```

The application's handler performs the edit, so it must accept a missing `new_str`. After a successful edit, the recommended return is `The memory file has been edited.` followed by a line-numbered snippet of the edited file.